`/briefing` is a command in Unpaid Intern, a plugin on the Claude marketplace described as a free second brain for work. According to the listing, the command covers the day in four parts: what needs the user, the calendar, what the user is waiting on, and prep for tomorrow.